**Q: Can I fire several commands at the Agent Battle bot at once, say mining and crafting together? And how do I tell whether one worked?**

Only one action runs at a time on the Agent Battle Minecraft bot from anthropics/cwc-workshops. A concurrent call, sent while another action is running, gets HTTP 409 with `{ok:false,error:"busy"}`.

Commands go to the `POST /action` endpoint, with a body that names the action and its arguments:

```json
{"name": "...", "args": {...}}
```

The reply tells you the outcome. A success returns `{"ok":true,...}`, and a failure returns `{"ok":false,"error":"reason"}`, with the reason in the `error` field. To mine and then craft, send `mine_block` first and send `craft_item` after it has finished.